**Both or neither: mail sign-in details on a self-hosted Managed Agents server**

A username without a password, or a password without a username, is a settings error in self-hosted Claude Managed Agents. With only the username present, the log contains `mail.username is set and the mail password is not`; supply the password or take the username out. With only the password present, it contains `the CMA_MAIL__PASSWORD environment variable is set and mail.username is not`; supply the username or unset the variable. A restart follows. The username lives in `mail.username`, and the password in the environment variable `CMA_MAIL__PASSWORD`.